**Whose reasoning am I reading? With server-side fallbacks on, one Claude response in my Rust app seems to mix output from two models.**

It can. When a request in the Claude API Rust SDK (in beta) uses server-side refusal fallbacks, enabled with the beta `server-side-fallback-2026-07-01`, the response content may include a `fallback` block. You recognize it by its kind:

```rust
for block in &message.content {
    if block.kind() == "fallback" {
        println!("A model refused before this point");
    }
}
```

Treat that block as a dividing line. Any thinking or tool calls that sit ahead of it were produced by the model that refused. Remove those from `message.content` before you call `tool_uses()` or `add_message()`, and leave the `fallback` block in place.